**Worst case, how far can an unattended workflow run go on self-hosted Claude Managed Agents if we change nothing?**

With the defaults, a single run can start 1,000 agents and last about a day. A workflow run is the background execution of a script that an agent wrote under dynamic workflows (beta), and each agent it starts makes model requests.

To limit the cost, have your clients set a session budget on each session whose agent has workflows. The amount is in cents, so "500" means $5. Treat the budget as a limit with some overrun: when the session reaches it, each running agent still finishes its current model request, so a run can spend several times a small budget.